The Anthropic-managed form of programmatic tool calling, where Claude invokes tools from code in a container, is switched on through a tool definition and leaves the developer with no infrastructure to run. It is the right choice for anyone on a supported platform and model who doesn't need an execution environment of their own. Supported platforms are the Claude API, Claude Platform on AWS, Claude Models on Google Cloud (Anthropic managed) and Microsoft Foundry (hosted on Anthropic). The code execution tool must be `code_execution_20260120` or later, and Managed Agents does not offer the feature.